**Tax Anxiety and the Design of Intuit Assist for TurboTax**

TurboTax is the flagship product of Intuit, and each year it helps millions of Americans accurately prepare and file their taxes. Accuracy is one part of what filers need. Another part, according to Intuit, is confidence that the return is right.

Nhung Ho, Vice President of AI at Intuit, described the problem in Anthropic's case study on the company: "There is a lot of fear associated with doing your taxes because you're worried about unintentionally making a mistake." Ho stated the goal that follows from it: "We want to build experiences that help our customers feel much more confident at every step."

To further boost filer confidence, Intuit worked closely with two other companies, Anthropic and Amazon Web Services (AWS). Together they integrated Claude, Anthropic's AI model, into Intuit's AI financial assistant, which is called Intuit Assist for TurboTax. The integration was made via Amazon Bedrock. The case study refers to Claude without naming a particular model version.

The result appears during the federal tax review, the stage at which a TurboTax customer sees a summary of their return. At that point the combined work of Intuit, Anthropic and AWS provides simple explanations of the tax calculations. Anthropic's case study gives these explanations two purposes: they help users better understand how their tax result is calculated, and they help users feel assured that their taxes were completed correctly.